**Q: I assumed London and Zurich were left out of the EU option for Claude on Bedrock. True? What about the Middle East and Africa?**

London and Zurich are both included. For the Messages API on Claude in Amazon Bedrock (`bedrock-mantle`), each of the eight European regions offers the Global endpoint type and the EU type, which routes across regions within that geography: London (`eu-west-2`), Zurich (`eu-central-2`), Frankfurt (`eu-central-1`), Paris (`eu-west-3`), Ireland (`eu-west-1`), Stockholm (`eu-north-1`), Milan (`eu-south-1`), and Spain (`eu-south-2`).

The Middle East and Africa regions have no geography option. Tel Aviv (`il-central-1`), UAE (`me-central-1`), and Cape Town (`af-south-1`) offer Global only, meaning dynamic routing across all available regions.